**Does ap-processor create the PO in my ledger?**

No. According to the `restock` skill in Anthropic's Small Business plugin, the `ap-processor` skill does not create purchase orders in the ledger. It reads them later, when a bill arrives, in order to run the three-way match, which compares the bill against the purchase order and against the receiving ticket. What `ap-processor` needs during a restock is a coded record placed where that match will look for it. The purchase order document itself stays with `inventory-planner`, the other skill in the chain.